**Whenever I select a `/btw` answer with my mouse and paste it somewhere, the lines break in weird places. Is there a cleaner way to copy it, and what other keys work in that overlay?**

Press `c`. In Claude Code's `/btw` overlay, that key copies the answer to your clipboard as raw Markdown. Mouse selection captures the terminal's hard-wrapped rendering instead of the source text, which is where your odd line breaks come from.

Once the answer has appeared, these keys also work:

| Key | Action |
| :- | :- |
| `Space`, `Enter`, `Escape` | Close the answer and go back to the prompt |
| `Up` / `Down` | Scroll through the answer |
| `x` | Clear the list of earlier `/btw` exchanges displayed above the current answer |